**Who sets up what for gVisor sandboxes on EKS**

Getting gVisor isolation for self-hosted Claude Managed Agents on Amazon EKS is split between the operator and the Helm chart. The operator supplies a node group, labels its nodes `cma.anthropic.com/sandbox-node=true`, taints them `cma.anthropic.com/sandbox-node=true:NoSchedule`, and registers gVisor's runtime with containerd as a handler called `runsc`. The chart's share is the Kubernetes side of the runtime: it registers a RuntimeClass pointing at that handler, under the name `gvisor`.